**End to end, which calls get every file out of a Managed Agents session in Go? I figured it's all under `client.Beta`.**

Only the listing half is. Collecting session files with the Anthropic Go SDK crosses two namespaces. `client.Beta.Files.ListAutoPaging` enumerates the files scoped to the session, and `client.Files.Download`, with no `Beta` in the path, fetches each one. Between the two steps, look at the file's `Downloadable` field. A download fails with a 400 when that field is false, so skip those entries.

```go
files := client.Beta.Files.ListAutoPaging(ctx, anthropic.BetaFileListParams{
    ScopeID: anthropic.String(session.ID),
    Betas:   []anthropic.AnthropicBeta{anthropic.AnthropicBetaManagedAgents2026_04_01},
})
for files.Next() {
    f := files.Current()
    if !f.Downloadable {
        continue
    }
    resp, err := client.Files.Download(ctx, f.ID, anthropic.FileDownloadParams{})
    if err != nil {
        panic(err)
    }
    data, err := io.ReadAll(resp.Body)
    resp.Body.Close()
    if err != nil {
        panic(err)
    }
    fmt.Println(f.ID, len(data))
}
if err := files.Err(); err != nil {
    panic(err)
}
```